Teams that want a generalized template of Anthropic's process for large code migrations with AI agents can get one from Anthropic. A caveat comes with it: the Bun port from Zig to Rust and Mike Krieger's port from Python to TypeScript did not actually run on this template. Anthropic's July 2026 Claude Code migration guide refers to it as the Migration starter kit.